`CLAUDE_RUNNER_SPAWN_REASON` has nine values: `session_created`, `no_runner_registered`, `hook_failed`, `runner_lost`, `runner_reported_failure`, `resumed`, `requeued`, `server_retry` and `prewarm`. The orchestrator of a Claude Code self-hosted environment, on v2.1.318 or later, passes it to the `spawn-runner` hook that starts on-demand runners. Each value states only the last cause Anthropic recorded for the session and does not describe the session's history. The variable can be unset, and Anthropic can add values. Self-hosted environments are in public beta on Team and Enterprise plans.